**Do I still have to send `anthropic-beta: skills-2025-10-02` for the Claude Skills API? And will my old integration break if I leave it in?**

No on both counts. The Skills API, which creates and manages Agent Skills and their versions, has left beta and works without any beta header.

Moving off `skills-2025-10-02` is optional. Requests that still carry the header continue to work and continue to return the beta response shapes, so an existing integration runs as it did until you change it. What changes things is removing the header: those requests then switch to the current shapes. For example, `display_title` becomes `display_name` and `latest_version` becomes `latest_version_id`, so update the code that reads responses when you drop the header.